Dmitri, the systems administrator at a freight company, has finished registering his own application in Microsoft Entra. He now has the Claude add-in's XML file open, sees many web addresses in it, and is unsure which ones to touch.

Claude for Outlook learns about an organization's own Entra app through its manifest, the file an administrator uploads to deploy the add-in. Dmitri copies the client ID from the app's Overview page, opens the manifest in a text editor, and searches for `https://pivot.claude.ai/?m=`. At the end of every URL that starts this way, inside the quotation marks, he adds:

```
&amp;graph_client_id=YOUR_CLIENT_ID
```

He replaces `YOUR_CLIENT_ID` with the value he copied. Lines that refer to a URL by `resid` need no change, and neither do the icon or support URLs. He then saves the file, uploads it, and deploys it.